`CompactBeforeNextTurn` is a method of the beta tool runner in Anthropic's Go SDK for the Claude API, the helper that automates tool use loops. Calling it replaces the conversation history with a summary. It takes an `anthropic.BetaCompactionConfigUnionParam` value, and it needs `anthropic.AnthropicBetaCompact2026_09_04` in `Betas`.

```go
runner.CompactBeforeNextTurn(anthropic.BetaCompactionConfigUnionParam{})
```